An event planner spends most of her day at venues, away from her desk. She is tired of tools that only respond while she sits and types, and she would like something that flags what matters, takes on a job, and does not stop when she walks into a meeting.

Anthropic describes Claude Duet, an app released as a research preview on October 21, 2026, as working this way. In it Claude acts as a proactive agent, and the changelog lists four behaviors. Claude brings the user what needs their attention. It does the tasks that the user hands it. It keeps going after the user steps away. It can also take action in apps, specifically the ones the user has connected. The planner would need a Pro, Max, or Ultra plan, and access is by waitlist, starting in the US.